In Claude Managed Agents (beta), the term "scheduled deployment" means an agent attached to a recurring cron schedule. Whenever the schedule fires, the platform creates a session for that agent autonomously, so a week of nightly firings produces seven separate sessions. The feature is meant for work whose timing is predictable, such as hourly monitors, nightly triage and weekly compliance scans. Its endpoints require the `managed-agents-2026-04-01` beta header.